# Troubleshooting: `can_use_tool` is never called for some tools

**Applies to:** the Python Agent SDK (`claude-agent-sdk`).

**Symptom.** You wrote a `can_use_tool` callback to inspect tool calls, yet Claude reads and edits files without your function running. The options include these settings:

```python
options = ClaudeAgentOptions(
    permission_mode="acceptEdits",
    allowed_tools=["Read", "Grep", "Glob"],
)
```

**Cause.** The callback stands in for the interactive permission prompt, so the SDK invokes it only when permission evaluation ends in a prompt. A call that is already approved has nothing to prompt about. Approval without the callback comes from:

- an entry in `allowed_tools`, as with `Read`, `Grep` and `Glob` above
- an allow rule in settings
- the permission mode itself; `"acceptEdits"` auto-accepts file edits, so those edits go straight through

**Fix.** Move the check into a `PreToolUse` hook. That hook also runs for calls that `allowed_tools`, a settings allow rule or the mode approved, which makes it the place for logic that has to see them.

If you only want edits to stop being accepted automatically, change the mode. `"default"` gives standard permission behavior, and `"plan"` is the planning mode, where Claude explores and plans.

**A related surprise.** The opposite can happen too: a call matches an allow rule and still isn't approved up front. Some actions are never auto-approved by any permission mode, and an allow rule does not pre-approve them.